**Commentary split between `text` and `thinking` blocks**

One agent run on `claude-sonnet-5-6` can show a quick "Opening the config file." in a `text` block, then a lengthier explanation of findings in a `thinking` block. Length decides the split. Claude Sonnet 5.6 leaves short remarks as `text`, as do Claude Sonnet 5.5 and Claude Opus 5.6. Notes between tool calls that exceed a sentence or two go into `thinking` blocks, where the Claude API calls them progress updates, a beta feature.